`has commits that are not pushed anywhere` was the refusal Claude Code gave before v2.1.248 when deleting a background session, even if its git worktree's commits were already on the local copy of the default branch. Version 2.1.248 let that delete succeed under two conditions together: the worktree's commits were on the local copy of the `origin` remote's default branch, and the main checkout had that branch checked out. Background sessions are Claude Code conversations running without a terminal, listed in agent view (`claude agents`, research preview).